**TCGA cohorts covered by Pathology Explorer**

Owkin's Pathology Explorer, which Claude accesses through the Owkin connector, offers its slide-level features on 26 cohorts from the TCGA database: TCGA_ACC, TCGA_BLCA, TCGA_BRCA, TCGA_CESC, TCGA_CHOL, TCGA_COAD, TCGA_DLBC, TCGA_ESCA, TCGA_HNSC, TCGA_KICH, TCGA_KIRC, TCGA_KIRP, TCGA_LIHC, TCGA_LUAD, TCGA_LUSC, TCGA_MESO, TCGA_OV, TCGA_PAAD, TCGA_PRAD, TCGA_READ, TCGA_SARC, TCGA_STAD, TCGA_THCA, TCGA_THYM, TCGA_UCEC and TCGA_UCS. These features include cell counts and densities, nuclear morphology and spatial organization.